**I thought OAuth metadata edits for an MCP tunnel connector always took effect within five minutes. Ours didn't. What did I miss?**

Five minutes is the good case. Claude keeps a saved copy of the metadata, you can't clear it, and edits apply only when Claude rereads it at a sign-in. With a Tunnel OAuth configuration or split metadata in Claude Enterprise, the MCP server's and authorization server's metadata are saved together. If both reads succeed, a sign-in rereads both once the copy is over 5 minutes old. If either fails, Claude can use the copy for up to 24 hours, so a correction to either document, such as to `resource`, has to wait. The copy doesn't affect the issuer and endpoints in a Tunnel OAuth configuration.